To hand an Owner's setup token to a Claude Enterprise MCP tunnel install on Kubernetes without showing it on screen, read it with `read -rs` and pipe it to `kubectl`. The bash or zsh commands below first remove a leftover Secret, if one exists, and create nothing when the input is empty. The token lands under the key `setup-token` in the Secret `tunnel-setup`, confirmed by the output `secret/tunnel-setup created`.

```bash
kubectl -n mcp-tunnel delete secret tunnel-setup --ignore-not-found
(
  printf 'Setup token: '; read -rs TOKEN; echo
  [ -n "$TOKEN" ] && printf %s "$TOKEN" |
    kubectl -n mcp-tunnel create secret generic tunnel-setup \
      --from-file=setup-token=/dev/stdin
)
```